**`moderate_message` and `moderate_message_with_definitions` differ in their category input**

`moderate_message` and `moderate_message_with_definitions` are two Python functions from Anthropic that moderate text with the Claude API. Their second parameter separates them. The first accepts `unsafe_categories`, a collection of names. The second accepts `unsafe_category_definitions`, a dict that maps each name to a detailed definition, and it places names and definitions alike in the prompt.

```python
# In moderate_message(message, unsafe_categories)
unsafe_category_str = "\n".join(unsafe_categories)

# In moderate_message_with_definitions(message, unsafe_category_definitions)
unsafe_category_str = "\n".join(
    f"{category}: {definition}"
    for category, definition in unsafe_category_definitions.items()
)
```